**Where the refusal note goes after a stopped response**

How much of a stopped Claude Opus 5.6 response you retain decides where to put the refusal note, the text informing the model that a safety classifier stopped it. With nothing retained, the note becomes a `text` block closing your most recent `user` message. Otherwise, send a `user` message after the stopped response, and account for every tool call that never ran by opening that message with an error `tool_result` block per call.